**When paging through a Claude API list goes wrong**

*The script sees only some of the items.* A list response from the Claude API is a single page: its `data` array holds at most `limit` items, where `limit` is the query parameter for the page size. On the many endpoints that use page cursors, keep requesting with the `page` query parameter set to the last response's `next_page` value until `next_page` comes back `null`.

*The script tries to compute the next page.* The `page` parameter is not a page number. It takes an opaque cursor copied from an earlier response, so `page=2` is the wrong approach.

*A saved cursor is reused after the sort changed.* Endpoints that support sorting accept `order=asc` or `order=desc`. Each cursor belongs to the `order` in effect when it was created and is not valid with the other one. Keep sending the same `order` for the whole traversal, and start over without a cursor to switch direction.

*There is no `next_page` field in the response.* The endpoint probably uses the other cursor scheme. The Models API (`GET /v1/models`), the Message Batches API, and several Admin API endpoints paginate by ID:

| | Page-cursor scheme | ID scheme |
| --- | --- | --- |
| Query parameters for position | `page` | `after_id`, `before_id` |
| Response fields | `next_page` | `has_more`, `first_id`, `last_id` |

A loop that treats a missing `next_page` as the end stops after one page on these endpoints. The reference page for each endpoint lists its exact pagination fields.